The message that currently accompanies the Compliance API error `transcript_read_server_busy` (status 429, type `rate_limit_error`) reads:

```text
Too many large session transcripts are being read at once. This is not a limit on your organization. Retry this request after the number of seconds in the retry-after header.
```

Anthropic might reword this text over time, so a client should not compare against it. Branch on `error.details.error_code`, the field of the error body that carries `transcript_read_server_busy`. Status and type are not enough, because ordinary rate-limit responses share both.